Reviewers on a hiking-trail app keep asking the same thing about pull requests that touch the Claude agent's file: which fields will really change on the live agent? The author has been typing out a summary by hand and sometimes misses one.

The `--dry-run` flag of `ant apply` produces that answer. `ant apply` is the `ant` CLI command (version 1.30.0 or later) that creates and updates Claude API resources from files. With the flag, it prints the detailed plan and exits without changing anything:

```bash
ant apply --dry-run agents/trail-guide.md
```

For a resource that would be new, the output lists its fields. For one that would be updated, it gives a field-by-field diff. These are the same details that answering `d` reveals at the interactive approval prompt. The author pastes the output into the pull request, then runs the command without `--dry-run` after review.